`builtinToolPolicy`, a Claude Desktop setting for third-party (3P) deployments, was changed in v3.1623.0 on 2026-10-20 to accept every built-in tool name that Claude Code publishes. As a result, an entry for a tool such as `CronCreate` or `LSP` is no longer dropped, which is what happened to such entries before this version.